The Instrument Data to Allotrope skill for Claude detects the instrument type automatically when it handles a raw laboratory output file. For parsing, it relies on the allotropy library when that library is applicable, so allotropy is not necessarily used on every file. Benchling authored allotropy. The skill converts the files to Allotrope Simple Model (ASM) JSON or to a flattened 2D CSV.